Virale is ChatPlace's content agent for Instagram creators, built with Claude Code. It scans live Instagram data in the creator's niche, language and country to find what is performing that week. The agent then runs the full production sequence in one conversation: niche research, script writing, cover image generation, chatbot creation and publication to Instagram. According to Anthropic's ChatPlace case study, this workflow used to require five separate tools and several hours.